Exact results can reach a large language model's answer when the user's question is evaluated precisely first. One listing in the Claude Marketplace describes this process: after a user submits a query, the model (the LLM) works with Wolfram to turn it into Wolfram Language, and the evaluated results become part of the LLM's response. The listing is Wolfram's, and the product it describes is the Wolfram MCP Server.